**"Everyone ships": the first principle of The Claude Code guide for startups**

Michael Segner's "The Claude Code guide for startups," dated August 20, 2026, set out five operating principles for how fast-growing startups use Claude Code to ship. The principles came from interviews with more than a dozen companies, which the guide described as shipping like organizations ten times their size.

The first of the five is "Everyone ships." Its reasoning is that agentic coding lowers the barrier to entry, so the person who understands a problem can ship the first version of the fix. According to the guide, Claude Code lets someone create functional features without fluency in a coding language and without knowing how to use an IDE (integrated development environment). Mads Lunau Liechti, co-founder of Parahelp, described the effect at his company: "Not only were engineers shipping much more, but non-technical people (like me) were also suddenly shipping UI changes and other product improvements."

The principle has limits. The guide found that the interviewed startups still had a division of labor, in which marketers focused on marketing and developers on developing. What was open to everyone was the first step of turning an idea into a working prototype, which the guide calls going from 0 to 1.

It also observed that the most effective startups did not leave these contributions to chance or individual ambition. They built mechanisms to make them systemic, and the guide describes three: creating connections, standup showcases and sharing skills.